# From clicks to code: replacing manual Claude admin chores

Administrators usually begin in a browser. This checklist pairs routine chores with the API that lets a program take them over. Start by identifying the organization: a Claude Console organization is for building with the Claude API, and a Claude Enterprise organization is for using Claude apps such as claude.ai.

## If you work in the Claude Console

- [ ] **Looking after workspaces and members.** The Admin API handles both from code. Workspaces are the units in which requests to Claude run, often one for each team or environment.
- [ ] **Looking after Developer API keys,** the keys that call Claude. These also fall under the Admin API.
- [ ] **Opening the Usage and Cost pages.** The Usage and Cost Analytics API reports token usage and cost.
- [ ] **Finding out what happened.** The Compliance API reads activity records, using a Console Admin API key created after that API was turned on.

## If you work in claude.ai Organization settings

- [ ] **Maintaining members and groups.** Use the Admin API.
- [ ] **Checking the Analytics dashboard.** The Analytics APIs report how people use Claude.
- [ ] **Tracking tokens and cost.** Use the Usage and Cost Analytics API.
- [ ] **Reading records.** The Compliance API reads activity records, and in Claude Enterprise it reads chats and files too.

An Enterprise Admin API key reaches the APIs that its scopes cover.

## A naming trap

Reporting comes in two distinct families. Tokens and cost belong to the Usage and Cost Analytics API. Claude Code use, or the way people use Claude in Claude Enterprise, belongs to the Analytics APIs. A script that needs both kinds of figure draws on both families.